An airport's lost-baggage reply service is a Java application on Kubernetes with a SPIRE identity. Its developer sketched a callback that would fetch a fresh identity token (a JWT-SVID) whenever the Anthropic SDK needed one.

The Anthropic Java SDK has no place for that callback: it does not accept a token provider. For Workload Identity Federation with SPIFFE, Java reads the JWT-SVID from a file. Every other SDK language may choose between the file and a token provider.

The file is kept current by spiffe-helper, a sidecar that fetches the JWT-SVID from the SPIRE Agent socket and refetches it before expiry. The developer shares a memory-backed volume between the sidecar and the application container, then sets this on the application:

```text
ANTHROPIC_IDENTITY_TOKEN_FILE=/var/run/secrets/anthropic.com/token
```

The other federation variables are set alongside it: `ANTHROPIC_FEDERATION_RULE_ID`, `ANTHROPIC_ORGANIZATION_ID`, `ANTHROPIC_SERVICE_ACCOUNT_ID` and `ANTHROPIC_WORKSPACE_ID`.